# Design note: containing `org:admin` access when WIF configuration lives in code

**Goal.** We will manage our Claude Platform Workload Identity Federation (WIF) service accounts, federation issuers and federation rules through the Admin API under `/v1/organizations`. Doing so keeps the configuration in infrastructure as code, lets CI provision it, and makes it reproducible across organizations without clicking through the Claude Console.

**Constraint.** These endpoints require an OAuth bearer token with the `org:admin` scope, which Anthropic gives only to admin-role users and service accounts. The scope opens the whole organization. A workspace binding does not narrow it, because the endpoints ignore the binding. The design therefore limits who can obtain the token.

**Decision 1: one trusted workload.** A single federation rule grants the scope. We create it on the Console's Workload identity page (`platform.claude.com/keys/workload-identity`) through **Connect workload**, choosing `org:admin` as the OAuth scope in **Advanced rule options**. The wizard either makes a new service account with the Admin organization role or has us select an existing admin one.

**Decision 2: an exact subject.** The rule's `subject_prefix` is `repo:my-org/my-repo:ref:refs/heads/main`, a protected GitHub Actions branch. Without a trailing `*`, the value must match exactly. We ruled out `repo:my-org/my-repo:*` because pull request runs, even those triggered from forks, satisfy it, and any pull request author could then mint an admin token.

**Decision 3: a dedicated shell for human admins.** Running `ant auth login --profile admin --admin` changes the `ant` CLI's active profile to `admin`, and other shells share that profile. Clients in them that follow the active profile can act as admin until it is switched back. Where `ANTHROPIC_AUTH_TOKEN` is exported and `ANTHROPIC_API_KEY` is unset, the SDK and CLI send that token on all calls under any profile. Admins work in a shell reserved for the purpose and undo the sign-in changes, including the active profile, when finished.